An online tea merchant's agent has a paragraph in its prompt that explains how to ask a staff member for shipping updates. The developer would rather give it a structured call that takes one order number.

On Claude Managed Agents (beta), that call is a custom tool, which the merchant's own code executes. It is declared as an entry in the agent's `tools` with four fields:

```json
{
  "type": "custom",
  "name": "get_order_status",
  "description": "Look up an order in the internal fulfillment system by order ID.",
  "input_schema": {
    "type": "object",
    "properties": {
      "order_id": { "type": "string", "description": "The order ID" }
    },
    "required": ["order_id"]
  }
}
```

`type` marks the entry as custom, `description` says what the tool does, and `input_schema` defines a required string `order_id`. The declaration contains no logic. A self-hosted sandbox worker or another client must serve the tool under the same `name`.